A pull request at a prenatal-care app adds a record for each end customer to Anthropic's side, and one field copies the customer's diagnosis from the app's database. The Claude API organization is HIPAA-enabled, and the author reasons that this makes the field safe.

The field has to come out. The request goes to the user profiles API (`/v1/user_profiles`), which HIPAA-enabled organizations can use but which is not a HIPAA-eligible service. Protected health information (PHI) must not be included in the profile data sent to it.

Profiles are metadata about end customers and contain no prompts or outputs. They are not eligible for zero data retention, neither Legacy ZDR nor the beta Enterprise Frontier Safeguards (EFS) ZDR. Profile data is retained under standard policy until the profile is deleted, so the app should delete profiles that it no longer needs.